Before approving a new add-on for his team, Dev, a growth lead at a subscription software company, asks a narrow question: what does it offer for the numbers they track, such as churn and sign-ups?

For Orion by Gravity, a Claude marketplace plugin presented as an autonomous AI analyst, the listing answers with its tool list. Tools are the named operations that the plugin provides, and five of them concern metrics:

```
list_metrics
get_metric
get_metric_results
get_metric_insights
execute_metric
```

One name begins with `list`, three with `get` and one with `execute`. Results and insights appear as separate tools, `get_metric_results` and `get_metric_insights`. Metrics are central to the product's pitch, since the listing says Orion connects business metrics with external data sources.